**Q: So Claude Opus 5.5 flopped in Netomi's tests and Fable is already the default in Cortex, correct?**

Neither part is accurate. Puneet Mehta, Netomi's Founder and CEO, said that when Netomi evaluated five frontier models in Cortex, the Claude-powered interface in its ADX Studio product, Claude Fable 5.2 came out ahead, but Claude Opus 5.5 also performed strongly. He credited Opus 5.5 with attractive speed and economics compared with Netomi's existing models. On the default, he described work in progress at the time of the interview: Netomi was working toward making Fable the default, and specifically for Cortex's most demanding reasoning.